**Can I leave `set -x` on in my runner wrapper for debugging? Only the ops team reads those logs.**

The session's user can see that output too, so remove `set -x` before deploying. In Claude Code self-hosted environments (public beta on Team and Enterprise plans), when the wrapper script or the Claude Code child process exits non-zero, the runner posts the last lines of stderr to the session and also prints them in its own log. For the same reason, never print secrets to stderr. Redirecting stderr elsewhere has a cost: sessions still run, but the runner reports a failure with the exit code alone. Keep stderr attached to the runner and control what gets written to it.